**`BrowserRefTarget` as the `target` of `form_input` (Claude Messages API)**

`BrowserRefTarget` is the type of the `target` field in the browser toolset's `form_input` action, which sets form element values in the Claude Messages API. The object identifies a page element through two fields: `type: "ref"` and a `ref` string such as "ref_7". That string must come from a prior `read_page` or `find` result. A reference is scoped to the tab that produced it, and it becomes stale after navigation or a major re-render.

```json
{ "type": "ref", "ref": "ref_7" }
```